During one clinic appointment a nurse drew blood, ran an ECG and gave a medication by IV push, followed by a second push. She assumed the visit charge covered all of it, and the billing clerk has asked her to confirm.

The procedure-coding skill in Anthropic's anthropics/healthcare repository treats these as ancillary services that ride alongside the visit, each billed separately. A blood draw for any lab is a separately billable venipuncture. Every lab test that was ordered and has a result in the note bills its own code. An ECG or pulse-ox performed in the visit also gets its own code.

For an injection, infusion or IV push given during the visit, the skill codes the administration plus an add-on for each additional sequential push or hour. Her list would show the venipuncture, the resulted labs, the ECG, the administration and one add-on for the second push.